**Publish app with no review wait**

**Publish app**, in the Claude Console, makes a Linked billing app live immediately when Anthropic invoices the owning organization for its API usage and the organization buys no prepaid credits (invoiced billing). The developer clicks **Publish app**, a dialog box opens, and a second click on **Publish app** inside it completes the step. Anthropic doesn't review the app, so no waiting period follows. Client authentication must already be set up. Linked billing belongs to the Claude Platform OAuth beta.